**Q: Last I checked, Voyage AI's multimodal embeddings covered text and pictures only. Has that changed?**

It has. `voyage-multimodal-3.5` can vectorize interleaved text, images and videos, meaning content where those types are mixed together. It is described as the first production-grade video embedding model. Your memory fits its previous generation, `voyage-multimodal-3`, which vectorizes interleaved text and content-rich images.

Call `voyage-multimodal-3.5` with `multimodal_embed()`, not the `embed()` method that text embedding models use. The context length is 32,000 tokens. The embedding dimension, or vector length, defaults to 1024, and 256, 512 and 2048 are available as well.